**`@Claude what can you access from this channel?`**

This Slack message asks Claude Tag which connections the current channel has. A connection links the channel to an outside app, such as Google Drive, Notion, Linear or Jira. Post the question in the channel you want to check:

```text
@Claude what can you access from this channel?
```

If the channel lacks a connection you want, an admin can add it. The check is useful before setting up request triage that files tickets or reads a runbook document.